Whether a scheduled task in Claude Desktop on 3P can keep approval for an MCP tool across runs depends on a lifetime in days. To stop offering such approvals and ignore stored ones, an administrator uses `0`, and a malformed value (anything but a whole number from `0` to `3650`) has the same effect. To offer time-limited approvals even with `mcpPersistentAlwaysAllowEnabled` at `false`, the value is `1` to `3650`. With no value or an empty one, approvals last indefinitely but work only while `mcpPersistentAlwaysAllowEnabled` is `true`. The key is `mcpScheduledTaskApprovalLifetimeDays`, which needs version 2.7032.0 or later.